# How Claude Code decides that a marketplace plugin has a new release

A Claude Code plugin marketplace is a `marketplace.json` catalog that people add with `/plugin marketplace add`. Each plugin in it has an entry in the catalog and can also have its own `plugin.json` file. Whether a user receives a maintainer's changes depends on the plugin's computed version: Claude Code delivers a new copy only when that version differs from the one the user already has. It reads the version from `plugin.json` first and from the marketplace entry second. Releasing therefore means changing `version`.

## Two strategies

For every install except an in-place load or one from a `command` source, a maintainer picks one of these:

1. **Increase `version` with each release.** Users keep their cached copy until the string changes. A plugin that declares `"version": "1.0.0"` and then receives new commits under the same string delivers none of those commits.
2. **Omit `version`.** Users follow the plugin's commits. This requires leaving the field out of `plugin.json` and out of the marketplace entry.

## One location only

Declaring `version` in both places is a mistake. Claude Code takes the `plugin.json` value and gives no warning. The command `claude plugin validate` does report a disagreement, in this form:

```
Entry declares version "<a>" but <path>/plugin.json says "<b>"
```

## The in-place exception

When a user has added a marketplace from a local path and loads a plugin from it in place, `version` has no control over what they get. The plugin loads the maintainer's current files each time a session starts, regardless of its version string.